# Checklist: four settings in `_state.json` for a Claude eval report

The report for an eval built with the `/claude-api build-eval` workflow takes its column setup from `.claude/hillclimb/<flow>/_state.json`. Go through these items before sharing a report.

1. **Declare every metric under `metrics`.** The ids and labels listed there tell the report which score columns to draw. Hold each `label` to 14 characters or fewer, because the full viewer's legend is narrow and cuts longer text with an ellipsis. "Answer match" fits. "Answer match (exact, after normalizing)" does not, and its qualifier belongs in `metrics.md` along with units and definitions.

2. **Check which metric leads.** The headline metric is the first entry with `kind: "binary"`, or the first entry overall when none is binary. The Summary tab, the lite report, the trajectory file and `--verify` all follow it. A format check that always passes makes a useless headline, so put the metric you care about at the top of the list.

3. **Match the perf columns to what was measured.** By default the full viewer looks up these side-channel keys by exact name: `latency_s`, `tool_calls`, `web_searches`, and `usage` containing `input_tokens`, `output_tokens`, `cache_read_input_tokens` and `cache_creation_input_tokens`. A flow with no web search would show a column of zeros. Add a `perf_fields` list naming your own fields when the runner skipped some defaults or when other per-case fields say more about the flow.

4. **Supply rates for unlisted models.** The full viewer has a built-in price table. For a model it lacks, add a map of the form `prices: {model_id: {in, out}}`. In the eval cost recipe, cache writes are charged at 1.25× the input price.